One span per call is how the advisor tool's model calls show up in Claude API traces. If the advisor tool calls its model three times, tracing has three spans, each reporting the advisor's model along with token usage. This coverage was added to API tracing on December 16, 2026, and the span to look for is `anthropic.model_request`.